**Q: I've been gluing `partial_json` chunks together and parsing them myself to get Claude's tool arguments. Is that the intended approach?**

No, the Anthropic Python SDK assembles them for you. In a manual streaming tool loop, iterate the events, then call `stream.get_final_message()` while still inside the `with` block, and run tools from that completed message:

```python
with client.messages.stream(
    model="claude-opus-5-6",
    max_tokens=64000,
    tools=tools,
    messages=messages,
) as stream:
    for event in stream:
        if event.type == "input_json":
            print(event.partial_json, end="", flush=True)
    response = stream.get_final_message()

tool_uses = [b for b in response.content if b.type == "tool_use"]
```

Every `tool_use` block is one call: `block.id` identifies it, `block.name` names the tool, and `block.input` holds the parsed arguments. Parsed does not mean correct, so check `response.stop_reason` and validate `block.input` before use.